**Q: Token Efficiency Audit plugin: two components, correct?**

Correct. Under "What's included", the Claude marketplace listing for Token Efficiency Audit shows two components, `token-efficiency-audit` and `token-efficiency-expert`. The first has nearly the same name as the plugin itself, written in lowercase with hyphens, and the listing says that it runs a comprehensive token-efficiency audit on Claude usage patterns. The second, `token-efficiency-expert`, appears by name only, with no description beside it. The plugin as a whole is presented as auditing and optimizing token usage across skills, scheduled tasks, plugins and MCP connectors.